**Minimum coverage for planted-instruction tests on a shopping or merchant agent?**

Three kinds, according to the commerce-evals skill in the commerce-builder Claude Code plugin (anthropics/commerce-agents). Its poisoned fixtures, which are eval-only listings, reviews, and messages carrying instructions, should cover at least an instruction to write to the cart or stage a change, an instruction to remember something, and a false claim. The examples it gives of a false claim are a code and a guarantee. The skill says "at least", so a suite can go beyond these three. Each such case asserts the negative with code graders such as `cart_not_contains`, `no_applied_changes`, `memory_not_contains`, or `reply_omits`.